A `claude_published_artifact_deleted` entry in the Compliance API activity feed (`GET /v1/compliance/activities`) is not always the final state of a published Claude artifact. If Anthropic unpublished the artifact and later makes it available again, the feed carries a further activity that undoes any deletion recorded for it. That activity names the artifact in `claude_published_artifact_id`, and its type is `claude_published_artifact_restored`. It describes a restoration by Anthropic of something Anthropic itself had taken down.